**Retrieve a Memory Version: the 200 response**

The beta Retrieve a Memory Version endpoint of the Claude API answers with one memory version, the record of a single change to a memory. Its example 200 body has thirteen top-level fields, with `operation` shown as `"created"` and `type` as `"memory_version"`. Most values below are placeholders.

```json
{
  "id": "id",
  "created_at": "2019-12-27T18:11:19.117Z",
  "memory_id": "memory_id",
  "memory_store_id": "memory_store_id",
  "operation": "created",
  "type": "memory_version",
  "content": "content",
  "content_sha256": "content_sha256",
  "content_size_bytes": 0,
  "created_by": {
    "session_id": "x",
    "type": "session_actor"
  },
  "path": "path",
  "redacted_at": "2019-12-27T18:11:19.117Z",
  "redacted_by": {
    "session_id": "x",
    "type": "session_actor"
  }
}
```